To preserve randomization and keep efficacy analyses conservative, a protocol can count every randomized participant in the arm to which they were assigned, even if they actually received a different treatment. Nobody who was randomized is left out. This group is called the Intent-to-Treat population, abbreviated ITT, and the clinical-trial-protocol skill in Anthropic's anthropics/life-sciences repository uses it as the primary efficacy population in Section 9.3 (Populations for Analyses) of the protocols it generates.